**My inbox is a mess every morning. If I connect email to the legal plugin and run the daily brief, what kinds of messages is Claude supposed to pull out?**

Provided email is connected, the `/brief` skill in Anthropic's legal plugin (repository anthropics/knowledge-work-plugins) tells Claude to look for six kinds of item when you run `/brief daily`:

- new contract requests or review requests
- compliance questions or reports
- responses from counterparties on active negotiations
- flagged or urgent items from the legal team inbox
- communications from external counsel
- regulatory or legal update newsletters

Email is one of five source types in the daily brief, alongside calendar, chat, the CLM (contract lifecycle management system) and the CRM (customer relationship management system).